The Onfire connector for Claude has four dataset tools: `list_datasets`, `describe_dataset`, `query_datasets` and `download_dataset`. Six further tools accompany them, named `describe_onfire_schema`, `get_tenant_settings`, `get_current_tenant`, `ask_onfire`, `load_onfire_guide` and `resolve_insights`. Onfire, the company behind the connector, is an AI revenue-intelligence platform for technical-buyer go-to-market work.